**Payloads stay hidden, metadata does not**

The contents of Model Context Protocol (MCP) requests and responses are unreadable to the company that carries traffic for MCP tunnels on Claude Platform (research preview). Some facts about the connection do reach it: your tunnel's assigned `*.tunnel.anthropic.com` subdomain, when connections happen and how many bytes they move, a host fingerprint from the cloudflared connector, and the egress IP address of the machine running cloudflared. That company is Cloudflare, which supplies the outbound transport, acts as a subprocessor during the preview, and is limited in its use of the telemetry by an agreement with Anthropic.